`chronograph-markup-markdown-brief` is part of the Chronograph GP plugin for Claude and deals with valuation changes. It identifies which portfolio companies were marked up or down in the period and quantifies each change. It then surfaces the stated basis for the change and ranks the changes by impact on fund NAV (net asset value). Its inputs are Chronograph investment metrics.